**Control flow after a migration: from the OpenAI Agents SDK to the Claude Agent SDK (Python)**

Porting an agent moves two responsibilities, guardrails and conversation state, closer to your own code.

A guardrail is a check on the user's message or on the agent's answer. In the OpenAI Agents SDK, an input guardrail that blocks a message raises an exception, and the caller must handle it. Here `run_oai` is the application's own function that runs the OpenAI agent:

```python
from agents.exceptions import InputGuardrailTripwireTriggered

try:
    oai_out = await run_oai(msg)
except InputGuardrailTripwireTriggered:
    oai_out = "[guardrail: InputGuardrailTripwireTriggered]"
```

The Claude Agent SDK port expresses both checks as plain functions that return an allowed flag and a message. The run function calls the input check first. If the check fails, the function returns the rejection text, for example a request to include a dollar amount, before opening a client, and the agent never runs. Otherwise it enters `async with ClaudeSDKClient(options=expense_options) as client:`, where `expense_options` is the agent's `ClaudeAgentOptions`, sends the message with `await client.query(msg)`, and gathers events with `async for event in client.receive_response(): messages.append(event)`. The output check then examines `messages[-1].result or ""`, and when it fails the user sees an override message instead of the answer.

Conversation state has two mappings. An application that called `result.to_input_list()` and re-sent the history, holding it in client memory, now reuses one open `ClaudeSDKClient`. It drains the first turn with `async for _ in client.receive_response(): pass` and calls `.query()` again on the same client. Nothing is re-sent, and the conversation lasts only as long as the process. An application that used `conversation_id`, which is server-side and survives process restarts, now passes `resume=session_id`. That transcript is written to local disk, so it survives restarts but stays on one machine.